**Q: My Agent Skill has three paragraphs describing how the final report should look, and the agent still gets the layout wrong. Should I describe it in even more detail?**

More prose is the less reliable route. When an Agent Skill (instructions for an agent, written in a `SKILL.md` file) needs output in a specific format, give the agent a template: the actual structure, with headings and placeholders, that it should fill in. Agents pattern-match well against concrete structures, so a template works more reliably than a written description of the same format. Replace your three paragraphs with a block like this:

```markdown
# [Analysis Title]

## Executive summary
[One-paragraph overview of key findings]
```

Add whatever other sections your report needs, laid out exactly as you want them to appear.